**Quick one: what shapes of thinking removal does the Claude API tolerate on Claude Fable 5.1?**

Only trimming from the ends. Claude Fable 5.1 has preserved thinking, meaning the API verifies replayed `thinking` blocks against the conversation that produced them. The check accepts three kinds of removal:

- a run of the oldest blocks, taken from the front (if the history has a compaction block, the oldest ones after it)
- a run of the newest blocks, taken from the back
- both of those together

Whatever survives has to be one contiguous window of the original blocks. When working out the window, count adjacent thinking blocks within a single turn as one. No other pattern is accepted, and a block you remove should stay removed on all later requests.